**Are my mod's file and network calls private from other mods?**

*I figured that when my Claude Code mod calls `$.fs.read`, that's just between it and the disk. Someone told me another mod can step in. True?*

They're right. In the mods API, the `$` object given to hooks, file, process, and network calls are also events, and so are most other calls. Your `$.fs.read`, for example, is the `fs.read` event. Because of this, a mod that sits earlier in the chain than yours can observe the call, rewrite it, or refuse it. It works the other way too: if your mod is the earlier one, it can do the same to calls from mods after it.